Searching attachment records for one Slack channel's ID, a developer at a kayak tour company concludes that the guides' channel has no link to the booking connector. Her search checked only half of the routes.

A Claude Tag Bundle is a named set of access, and its targets are its attachments. In the Claude Tag API, a beta for Claude Enterprise organizations only, a target can reach a channel in two ways:

```json
[
  { "type": "slack_channel", "slack_channel_id": "slch_011CZkZmRt4vNq8sHbYw2KdX" },
  { "type": "slack_workspace", "slack_workspace_id": "slws_011CZkZnWa7xPc3uJfZe5LgT" }
]
```

These excerpts show both. A `slack_channel` target names the channel's `slch_` ID. A `slack_workspace` target names a workspace's `slws_` ID and covers that workspace's channels, so the channel's ID never appears in it. Her audit must match both kinds. Targets show only channels and workspaces, so other attachments need a look in claude.ai.